A warehouse assistant checks stock and reserves pallets, and Claude sometimes asks for both in one response. The developer put a single `try` around the whole batch, so a failed reservation also skips any lookup queued behind it.

In a hand-written agentic loop using the Anthropic Python SDK, guard each call individually. Every `tool_use` block (one tool request from Claude) gets its own `try`/`except Exception as exc`. A success is serialized with `json.dumps`; a failure becomes `str(exc)` plus `"is_error": True`. Below, `response` is the latest Claude API reply and `run_tool` is the application's dispatcher:

```python
tool_results = []
for block in response.content:
    if block.type == "tool_use":
        try:
            result = run_tool(block.name, block.input)
            tool_results.append({
                "type": "tool_result",
                "tool_use_id": block.id,
                "content": json.dumps(result),
            })
        except Exception as exc:
            tool_results.append({
                "type": "tool_result",
                "tool_use_id": block.id,
                "content": str(exc),
                "is_error": True,
            })
```

Both outcomes land in the same list that goes back to Claude.